Dana runs a small consultancy and has joined three different spaces around the Model Context Protocol (MCP): she attends a working call, chats on the project's Discord, and occasionally comments on an SDK repository. She assumed that each space had its own rules and that the chat server was looser than GitHub.

The MCP project policies work as one set. They apply to everyone who takes part in the project, whether in meetings, on Discord, or in any repository under the `modelcontextprotocol` GitHub organization. Dana is bound by the same standing policies in all three places. These cover conduct, antitrust, licensing and intellectual property, AI-assisted contributions, vulnerability reporting, EU Cyber Resilience Act stewardship, and communication and records. Group Leads and Facilitators link the list of policies from meeting agendas, so she can find it there before her next call.